An accounting-software team tuned its invoice-matching prompts on `claude-sonnet-4-6` and isn't ready to switch models. It now wants the agent's actions to pause for a person's sign-off and fears that this requires a newer model.

No switch is needed. Permission policies in Claude Managed Agents (beta, header `managed-agents-2026-04-01`) control which tool calls can run, and `claude-sonnet-4-6` is supported. The 4-series models that work with them are:

- `claude-opus-4-8`
- `claude-opus-4-7`
- `claude-opus-4-6`
- `claude-opus-4-5-20251101`
- `claude-sonnet-4-6`
- `claude-haiku-4-5-20251001`

Two of these IDs carry a date suffix, `claude-opus-4-5-20251101` and `claude-haiku-4-5-20251001`. For the sign-off, the team keeps its model and sets `default_config.permission_policy` to `{"type": "always_ask"}` on the toolset entry, so each call waits for approval.